**Q: After a turn-scoped system message has done its job, am I still billed for it on every request? Should I strip it from my history?**

You are not billed for it, and you should keep it. As soon as a later `user` message exists in `messages`, a system message with `clear_at: "next_user_message"` is cleared. A cleared message stays in the array, sends no text to the model and costs no input tokens. That holds on the request that first contains the later user message and on all requests after it. Resend it verbatim, since it is still part of the conversation history. This applies to the Claude Messages API beta enabled by the `mid-conversation-system-clear-at-2026-08-21` header.